**When an MCP client's bearer token stays the same**

A user may visit an external page to give a server sensitive information or third-party authorization, and the bearer token held by the Model Context Protocol (MCP) client is the same afterward as before. During that visit the client has one job, which is to give the user context about the URL the server is asking them to open. This narrow role applies to URL mode elicitation in the 2026-07-28 MCP specification.